**Planning disk space for idle workspaces on Compose**

A podcast production company runs self-hosted Claude Managed Agents with Docker Compose on a single machine. Each session writes large audio files, and the disk is modest. The developer is upgrading from 0.16.0 to 0.20.0 and wants to know how long those files will linger.

After an upgrade from 0.16.0 or earlier on Docker Compose, each session's `/workspace` directory usually remains for 7 idle days. The machine needs room for all the workspaces that pile up over that period.

If the disk can't hold a week of them, the retention period can be cut with the `CMA_SANDBOX_WORKSPACE_KEEP` variable in the `.env` file:

```
CMA_SANDBOX_WORKSPACE_KEEP=3d
```

The value `3d` is one example. The podcast team uses it, and sizes its disk for the shorter period.